A missing **Show previews in local notifications** row in Claude Code's `/config` menu can mean the gradual rollout of notification previews has not arrived for you yet, because the row is listed once it does. These previews let terminal desktop notifications show part of the conversation. On v2.1.348 or later, you disable them by writing `{"showNotificationPreviews": false}` in `~/.claude.json`.